`NODE_VERSION` is the environment variable that sets which Node.js version the Claude Code Base Action uses when it runs Claude Code in a GitHub Actions workflow. Its default is '18.x', and example values include '18.x', '20.x' and '22.x'. It can be set in the `env` block of the step:

```yaml
- name: Run Claude Code with Node.js 20
  uses: anthropics/claude-code-base-action@beta
  env:
    NODE_VERSION: "20.x"
  with:
    prompt: "Your prompt here"
    anthropic_api_key: ${{ secrets.ANTHROPIC_API_KEY }}
```